`WithRawResponse`, placed in front of `StreamStreaming` and awaited, gives a C# client a connected server-sent event (SSE) stream for a Claude Managed Agents (beta) session before anything is sent. Without it, `StreamStreaming` holds off connecting until the first read. The difference matters because the stream carries only events that come after the connection and replays nothing, so a message sent too early can produce events the client never sees.

```csharp
using var stream = await client.Beta.Sessions.Events.WithRawResponse.StreamStreaming(session.ID);
// Connected. Send the user message now, then read stream.Enumerate().
```